**Handover memo to the incoming operator**

You are taking over our plan to connect agents to a protected MCP server with workload authorization grants. This is a beta feature of self-hosted Claude Managed Agents: our server signs a short-lived grant for an agent and exchanges it for an OAuth access token. Access to self-hosted Claude Managed Agents is requested through the Anthropic account team.

Confirm the prerequisites before touching configuration. All servers need the latest release, not just some of them. The issuer and signing key must be unused by any other deployment. We need an authorization server that fits, or Keycloak, which is open source and takes extra setup. The MCP server must use the streamable HTTP transport at an `https` URL that contains neither a query nor `%`. You also need an API client pointed at our server.

Pay particular attention to who holds the signing key. That person or system can sign as any agent. Should the key leak, it keeps working until every authorization server drops it.

The setup itself is the operator's job and is done once per MCP server, so a second MCP server means a second pass. The sequence is fixed:

1. Have the authorization server and MCP server owners set up their servers to accept grants.
2. Check that the steps fit our server.
3. Allow the hosts and list the authorization server in the settings file.
4. Check all host entries.
5. Restart the servers.

Before step 3, both owners must confirm that no port needed for grants has a service that trusts requests from our network. Without both confirmations, stop.